**True or false: five claims about OpenTelemetry tracing on Claude Platform**

**1. "If a Claude API request has no spans, it never happened."** False. Spans are delivered on a best-effort basis, and a caller can leave out a request's spans by switching off the sampled flag in its `traceparent` header. Requests without spans are still counted by the Usage and Cost Analytics API, typically within 4 hours.

**2. "Usage can be followed one key at a time."** True. Group the results of the Usage and Cost Analytics API by `api_key_id` to see what each Developer API key uses. Spotting a leaked key is one reason to do so.

**3. "Prompt cache tokens go on top of input tokens."** False. The value of `gen_ai.usage.input_tokens` already contains the tokens read from the cache and the tokens written to it. Adding the cache attributes counts them a second time.

**4. "Each span reaches the observability platform exactly once."** False. A span can arrive more than once, for instance when a delivery is retried. Where the platform keeps duplicates, identify a span by its trace ID and span ID together and count it a single time.

**5. "Opening one trace of a Managed Agents session always shows its system prompt."** False, for three reasons. A session's spans can be spread over several traces, as happens when the application sends a later request from a new root trace. With multiagent orchestration on, the session can have several threads, and the prompt is found in `gen_ai.system_instructions` on a thread's first turn span (`anthropic.session.turn`). The attribute also needs the Full content mode, which adds prompts and responses to spans. The default mode, Metadata only, does not include them.